Yuki finds a vulnerability report from last month in her project folder and can't recall which version of the code it covers, or whether her half-finished edits were in the tree at the time.

The Claude Security plugin for Claude Code records this in a revision stamp. Inside the scan's `CLAUDE-SECURITY-<timestamp>/` directory is a file named `CLAUDE-SECURITY-REVISION-<commit>.json`, which states:

* which commit was scanned
* the scan effort used, meaning how deep the scan went
* whether uncommitted changes were part of the scanned tree
* how thoroughly the run was verified

Opening that file answers both of Yuki's questions. A full scan also works in a directory with no version control. In that case there is no commit to name, and the stamp carries `UNVERSIONED` in its place.